Tomasz is building a trip-planning chatbot on the Anthropic Messages API. A user types "I want to visit Lisbon," then asks "What should I pack?", and Claude replies as if no destination had been mentioned. His code sends only the newest user message each time.

The cause is that the Messages API is stateless: it does not remember earlier requests. A reference answer in the evaluation set of the Claude Cookbook guide on retrieval augmented generation (published July 2, 2024) put the rule plainly: a multi-turn conversation requires the full conversation history in every request.

His application therefore has to keep the history itself. It stores the Lisbon message and Claude's reply, adds the packing question, and sends all three in the second call. Each later call carries everything said so far plus the new message.